**Pasting the line printed at exit**

Amara gives her Claude Code sessions descriptive names full of punctuation, such as quotes and dollar signs. When she quits, she copies the printed line for picking the session up again and pastes it into her shell later. One day the line showed an identifier where the name used to be.

Claude Code 2.1.299 (October 14, 2026) changed the resume command printed at exit. It names the session by its ID and no longer by its name, so nothing in a session name can run when the line is pasted.

For worktree sessions, the printed command uses the short flags `-w` and `-r` if the long flags do not fit the terminal. If neither form fits for a kept worktree, rows above the command say where to run it. Amara should read those rows before pasting.